A workshop facilitator splits participants into small groups, and her developer wants to track two things: whether the connection has dropped and whether the group rooms are about to shut. The workshops run in Client View of the Zoom Meeting SDK for Web.

Two events cover this, according to the `zoom-meeting-sdk-web` skill in the Zoom plugin of Anthropic's knowledge-work-plugins repository. `onMeetingStatus` reports `data.status` as 1 for connecting, 2 for connected, 3 for disconnected or 4 for reconnecting. `onRoomStatusChange` reports breakout room status as 2 for InProgress, 3 for Closing or 4 for Closed. The same number means different things in each event, so a 3 is a disconnection in one and a closing room in the other.

```javascript
ZoomMtg.inMeetingServiceListener('onMeetingStatus', (data) => {
  console.log('Meeting status:', data.status);
});

ZoomMtg.inMeetingServiceListener('onRoomStatusChange', (data) => {
  console.log('Breakout room status:', data);
});
```